**`.mcp.json` servers when only a parent folder is trusted (Claude Code)**

`.mcp.json` is the file in which a project supplies MCP servers to Claude Code. In an interactive terminal session started outside a git repository, in a subfolder of a folder you trusted, Claude Code asks you before it connects those servers. A project can approve servers in its own settings, but those approvals don't count in this situation, so the decision to connect stays with you.